For a gateway that sends no keep-alive pings, administrators gained a way to make Claude Desktop wait longer, starting with version 6.28899.2 on 2026-11-19. On the Code tab the benefit stops at 900, so a higher number brings no extra waiting time there. The managed configuration key that extends this wait is `inferenceStreamIdleTimeoutSec`.